**Q: Kind of a beginner question, but the Claude beta Models API lists thinking types called `adaptive` and `enabled`. They both sound like "thinking is on." How are they different?**

The difference is who determines the amount of thinking. According to Anthropic's reference for the beta Models API, type `adaptive` means the model decides whether to think and how much. Type `enabled` means extended thinking in which the caller sets `budget_tokens`.

Both are values of `thinking.type` on a request. The `BetaThinkingTypes` object has a separate entry for each, with a `supported` boolean showing whether the model accepts that type. Those keys are meant to be read individually, so check `adaptive` and `enabled` separately for the model you plan to use.